Reaching 90.1% on Anthropic's internal agentic-coding benchmark took $2.92 USD per attempt in one two-model setup. The working model by itself at `high` effort got 88.4% for $1.38 USD, and at its default `medium` it scored 3.5 points below the setup, which cost about 3.5 times as much. The working model, or executor, was Claude Opus 5.5 at `high`, and the second model it consulted, the advisor, was the released Claude Fable 5.1.